If your client takes more than a week to respond to an agent's tool call, the session's files are still in place on a Docker Compose deployment of self-hosted Claude Managed Agents. The same is true when the answer is due from a worker. The stack leaves the session's volume, which holds `/workspace`, alone during the whole time the session is waiting for that tool call's answer.